Handing an application the database administrator's login felt wrong to the engineer behind a swim league's meet-results agent, so he looked for the intended setup.

Self-hosted Claude Managed Agents uses its own role and database, both named `cma_server`. He connects to the PostgreSQL server (version 16 or later) as an administrator, for example with `psql`, and runs this SQL. In place of `...` goes `PG_PASSWORD`, the password generated earlier in the install with `openssl rand -hex 32`.

```sql
CREATE ROLE cma_server LOGIN PASSWORD '...';
GRANT cma_server TO CURRENT_USER;
CREATE DATABASE cma_server OWNER cma_server;
```

The `database.url` value of the `cma-server` Helm chart then points to it, with his database's address:

```yaml
database:
  url: host=10.20.0.5 port=5432 user=cma_server dbname=cma_server sslmode=require require_auth=scram-sha-256
```

If the database doesn't store passwords as SCRAM, he leaves out `require_auth`.